Sometimes no drawing, spec or clause can be located for a nonconformance. Because the whole chain gates on the requirement citation, asserting a requirement that was never found is ruled out. The report is flagged as blocking instead, together with a statement of what was searched, and that result counts as normal and correct. This rule for nonconformance reports (NCRs) comes from the `ncr-writeup` skill in Anthropic's Claude for Manufacturing plugin, which directs Claude to read `reference/requirement-citation.md` on the subject.